The `onboarding` skill of the Claude for Manufacturing plugin is not part of a skill chain. It is the utility that every chain depends on, and the configuration it captures keeps the other skills from hard-coding assumptions or asking the same questions again on every run. Its metric is adoption and setup quality; it has no plant metric.